**Q: I keep hearing that Anthropic's agent teams have a "north star." I assume the agents work that out for themselves from the context they read?**

No, at Anthropic humans always set it. Lesson 3 of Anthropic's article "Building effective human-agent teams" is to set a north star in order to make agents more proactive. The article defines north stars as ambitious, wide-reaching goals that help teams decide which tasks and workstreams are the right ones. The humans on a human-agent team discuss, debate and document the goal, and they ground it in the company's mission and business goals. Agents receive it once it has been clearly articulated in writing, and it gives them a consistent direction to work toward.